**We fixed the underlying problem an hour ago, but the "circuit broken" count on our Claude Code self-hosted orchestrator still isn't zero. Shouldn't it have cleared itself?**

Fixing the cause doesn't unblock sessions, so the count can stay above zero afterward. `claude_code_self_hosted_orchestrator_queue_circuit_broken_sessions` counts sessions blocked from spawning, and each one stays blocked until one of two things happens: a user sends that session a new message, or an Owner retries it from the environment's **Activity** tab.

Alert whenever the value is above zero:

```
claude_code_self_hosted_orchestrator_queue_circuit_broken_sessions > 0
```

The series comes from the orchestrator, the optional autoscaling process that starts runners as sessions queue in Claude Code self-hosted environments, which are in public beta on Team and Enterprise plans.